Adding a second plant later should not alter how the first plant's settings are read, and every skill in the Claude for Manufacturing plugin should use the same read path however many sites exist. To achieve both, the plugin's config profile makes no special case for a company with one plant. That lone plant receives a site block of its own, named `(default)`, the marker seen in the profile's example heading:

```markdown
### Site: Fairview (default)
```